The QuickDesign skill gives Claude a specific question for cases where it is unsure which path a user is on: "Are you running this in Claude Code (with the CLI installed) or in claude.ai (web)?" QuickDesign can be reached through the local `quickdesign` CLI or through its remote MCP server, and the user's answer determines which of those surfaces Claude calls into.